**Worked example: repairing a streamed parse call for `anthropic` Python SDK 1.x**

An order-extraction script has a Pydantic class `Order` and two calls written for SDK 0.x:

```python
a = client.messages.parse(..., output_format=Order, stream=False)
b = client.messages.parse(..., output_format=Order, stream=True)
```

Both break on 1.x, because `stream` was removed from `messages.parse()` and from its counterpart `beta.messages.parse()`.

The first fix is a deletion:

```python
a = client.messages.parse(..., output_format=Order)
```

The second call asked for streaming and never received it, since the flag did not stream in 0.x either. Real streaming comes from `client.messages.stream()`, which accepts the same structured-output types, `Order` included:

```python
with client.messages.stream(..., output_format=Order) as stream:
    message = stream.get_final_message()
if message.stop_reason != "end_turn":
    raise RuntimeError(f"No structured output: {message.stop_reason}")
order = message.parsed_output
```

Here `get_final_message()` supplies the completed message. The script treats any stop reason besides `"end_turn"` as a missing result and reads `parsed_output` only after that test passes.

One more edit follows if the script passes `stream` to code that inspects its type. On 1.x, `isinstance(stream, anthropic.Stream)` is `False` for this object, and the `AsyncStream` check fails the same way for the async helper. The shim that once made those checks succeed has been removed together with its `DeprecationWarning`. The matching class is in `anthropic.lib.streaming`:

```python
from anthropic.lib.streaming import MessageStream

isinstance(stream, MessageStream)
```

Async code uses `AsyncMessageStream`. Checks against `Stream` stay only where the value is a raw `create(stream=True)` stream.